Tenants reach a property manager's maintenance assistant by email. The first request to Claude carries the raw body with trailing blank lines, while the stored copy used on later turns has been trimmed. Some emails also yield an extra text block containing only a newline, which storage discards.

Neither habit harms preserved thinking on the Claude API. Its prefix check, which confirms that the conversation before a replayed `thinking` block is unchanged, disregards whitespace at the start or end of a text block and disregards whitespace-only text blocks. So `"Sink is leaking\n\n"` and `"Sink is leaking"` compare as equal.

The developer can keep the trimming step and leave it out of any bug report. The allowance names the edges of a block and entirely blank blocks, so a step that also rewrites the words between those edges needs its own review.